**Q: I thought Claude Desktop always checked my credential helper's token before a turn in an SSH remote session. Why did a turn start on an almost-expired one?**

Claude Desktop checks the token before each turn that the user starts, but the check doesn't apply in some cases, and the Claude Code engine then holds its token until your provider or gateway refuses it. Examples include:

- `inferenceCredentialHelperTtlSec` is 120 seconds or less. Keep it above 120.
- Claude Desktop has restarted since the engine started, after a quit or for an update. Have the user begin the long turn in a new session.
- Claude starts the turn by itself. Allow for the time from the user's last message to the end of the last such turn.